**Compile-check phrasing on Claude Fable 5.1**

Compile-check phrasing means asking whether code compiles, as in "Does this program compile without errors?" On Claude Fable 5.1, this wording is one of three situations that raise the chance of a safeguard false positive, where the safety classifiers block a benign request and the response returns `stop_reason: "refusal"`. The recommended replacement asks about defects instead: "Are there any bugs in this program?"